Ranking, comparing, trending or simply reporting how a CRM is performing can be done from Claude for data held in ActiveCampaign, Zoho CRM, GoHighLevel, Pipedrive, Salesforce or HubSpot, with Windsor.ai as the route to that data. In the Windsor.ai for CRM & Pipeline plugin, the skill that does this analysis is `crm-insights`.